**Managing an organization's Plugins over HTTP**

An organization on the Claude platform that wants to add Plugins, look them up, change which version is served, enumerate them or remove them can do each of those things through an API. It can also work with a Plugin's versions, installation settings and shares:

```
/v1/organizations/plugins/{plugin_id}/versions
/v1/organizations/plugins/{plugin_id}/installation_settings
/v1/organizations/plugins/{plugin_id}/shares
```

All of these endpoints live under `/v1/organizations/plugins`, and together they make up the organization Plugins API, which is in beta.